Yusuf sells accounting software to mid-sized firms. He knows that a particular company is interested, but it has many employees, and he cannot tell whom to write to or whether he is overlooking a department with a say in the purchase.

The `find-my-buyer` skill in the Leadfeeder plugin for Claude identifies the best 1–5 contacts to reach out to at a named company. It ranks them by Buyer Persona fit, meaning how closely each person matches the type of buyer being sought, and by visit identification. It also adds a buying-committee coverage read, which shows which departments are covered, and that speaks to Yusuf's second worry. To use it, he names the company and asks Claude for the right contacts to reach, and Claude picks the skill.